**Q: How far can I trust Anthropic's "one change to a long cached conversation" numbers? What were the conditions?**

The measurement dates from October 20, 2026, and covered Claude Fable 5.1, Claude Opus 5.5, Claude Sonnet 5.5, and Claude Haiku 5.5. Requests went to the Messages API with no tools, adaptive thinking, each model's default effort, the 5-minute prompt cache, a cache breakpoint on the system prompt, and automatic caching. Each conversation held about 101,000 tokens, including a 20,000-token system prompt and 13 user turns of filler text. One request cached the conversation, a second added a short turn, and every measured request sent that longer conversation with a single change. Two conversations per model gave the same result.